**`-refresh-only`: seeing workspaces added to a federation rule**

The `-refresh-only` flag makes a plan reveal a workspace where someone enabled a federation rule outside Terraform. With the Anthropic Terraform provider, the added workspace appears in the rule's `workspace_ids` attribute. The view is temporary, because the next `terraform apply` saves the new list in state and later plans no longer show the change. The Compliance API records every such enabling or disabling of a rule, including who made it.

```bash
terraform plan -refresh-only
```